Two model IDs, one request: the author of a Python command-line tool that generates infrastructure scripts wants Claude Sonnet 5 to write and Claude Opus 5.6 to offer strategy, and she can't tell which ID goes where.

Claude Platform's advisor tool (beta) takes both. The top-level `model` is the executor, which does the task. The `model` inside the tool definition is the advisor, which the executor consults. In the Python SDK the call goes through `client.beta.messages.create` with the beta header in `betas`:

```python
client = anthropic.Anthropic()

response = client.beta.messages.create(
    model="claude-sonnet-5",
    max_tokens=16000,
    betas=["advisor-tool-2026-03-01"],
    tools=[
        {
            "type": "advisor_20260301",
            "name": "advisor",
            "model": "claude-opus-5-6",
        }
    ],
    messages=[
        {
            "role": "user",
            "content": "Write a nightly backup script with retries.",
        }
    ],
)
```

The tool's `type`, `name` and `model` are all required, and `name` must be `"advisor"`. This `claude-opus-5-6` advisor returns encrypted advice that only the executor can read, not her application.